Claude Tag, which a team adds to a channel as @Claude, can triage on-call alerts and diagnose incidents. When a paging alert that tags Claude arrives in the on-call channel, Claude takes on the on-call engineer's first job: finding out whether the alert is real and what changed. It then posts what broke, why it broke and a proposed fix in the alert's thread. The workflow depends on monitoring, paging and the code host being connected, and on Claude having been given the job and the runbook once as a standing responsibility.